**I've got a Skill ID and want its newest version and creation date. Do I need to loop over the full list?**

There's a direct lookup. In the Python SDK for the Claude API, `client.skills.retrieve()` takes a `skill_id` and returns the details of that single Agent Skill (a folder of instructions, scripts and resources that extends Claude). The returned object includes `display_name`, `latest_version_id` and `created_at`, so both values you want are on it:

```python
import anthropic

client = anthropic.Anthropic()

skill = client.skills.retrieve(skill_id="skill_01AbCdEfGhIjKlMnOpQrStUv")

print(f"Skill: {skill.display_name}")
print(f"Latest version: {skill.latest_version_id}")
print(f"Created: {skill.created_at}")
```